On a Mac, a Team or Enterprise user who wants Claude to click and type in approved desktop apps can start from either the terminal (CLI) or the Code tab in Claude Desktop. On Windows, the listed route is the Code tab in Claude Desktop. These are the surfaces Anthropic gave on December 4, 2026 for the beta of computer use in Claude Code.